**Why a rare, late failure waits its turn**

One bug in a Claude API integration damages 10% of conversations, starting at their thirtieth turn. Another damages every conversation from the second turn onward. Under preserved thinking (on models such as Claude Sonnet 5.5, where rewriting sent history costs the `thinking` blocks that follow the edit), the second bug is more urgent: it touches more conversations, and a conversation that breaks sooner gives up more blocks than one that breaks later. This ordering is called ranking causes by turns of reasoning lost.